**Frozen resolution, `overrides` and `patchedDependencies` in Claude Code plugins**

Frozen resolution means Claude Code's automatic plugin dependency install uses exactly the versions the lockfile pins. If `package.json` and the lockfile don't list the same dependencies, Claude Code skips the install. Two `package.json` fields also rule it out: a plugin that sets npm `overrides` gets no install from an npm lockfile, and a plugin that sets Bun `patchedDependencies` gets no install from `bun.lock`.